# Design note: failure handling in a plugin publishing pipeline

Our pipeline publishes builds to a Claude Enterprise organization through the Plugins API endpoint `POST /v1/organizations/plugins/{plugin_id}/versions`, using an Enterprise Admin API key. Each successful call stores a new version of the plugin. This note sets out how the job treats conflicts and server errors.

## State captured before the upload

The job reads the plugin and saves `latest_version_id` before sending any files. An error response does not always mean that nothing was written, and the saved value is required to find out whether a failed upload was stored.

## Responses and their handling

| Response | Meaning | Pipeline behavior |
| --- | --- | --- |
| `409`, no `error_code` | Another upload to the plugin, or a change of its served version, is in progress. | Retry after a short wait. |
| `409 skill_name_taken` | A library marketplace plugin adds a skill that has an organization skill's name. | Stop and notify the plugin maintainer. |
| `503 registration_pending` | The version was stored, but its registration did not complete. | Record the version as stored and flag it. |
| Any other `5xx` | The version might have been stored. | Treat the outcome as unknown until it is checked. |

The `skill_name_taken` case goes to a person because it has two possible fixes: renaming the skill, or removing the organization skill in claude.ai. The `409` without a code is handled by the job alone.

## Reporting success

A successful upload is reported as "stored". The job then fetches the plugin with `GET /v1/organizations/plugins/{plugin_id}` and reports "served" only if `served_version_id`, the version that members receive, equals the `id` in the create-version response.